**What arguments does `option.WithFederationTokenProvider` expect in Go?**

It takes two, and the resulting option goes to `anthropic.NewClient` in the Anthropic Go SDK (`github.com/anthropics/anthropic-sdk-go/v2`). The first is a token provider of type `func(ctx context.Context) (string, error)`, which for SPIFFE returns a JWT-SVID, the workload's signed token. The second is an `option.FederationOptions` struct, filled here from environment variables:

```go
client := anthropic.NewClient(
	option.WithFederationTokenProvider(fetchJWTSVID, option.FederationOptions{
		FederationRuleID: os.Getenv("ANTHROPIC_FEDERATION_RULE_ID"),
		OrganizationID:   os.Getenv("ANTHROPIC_ORGANIZATION_ID"),
		ServiceAccountID: os.Getenv("ANTHROPIC_SERVICE_ACCOUNT_ID"),
		WorkspaceID:      os.Getenv("ANTHROPIC_WORKSPACE_ID"),
	}),
)
```

Here `fetchJWTSVID` is your provider function. The SDK calls it before each token exchange with the Claude API, so the workload always presents an unexpired SVID. The `option` package is imported from `github.com/anthropics/anthropic-sdk-go/v2/option`.